**Reference lesson: writing `filter[]` expressions for connector usage**

`filter[]` narrows the results of `GET /v1/organizations/analytics/connectors`, the Claude API's Get Connector Usage endpoint for Claude Enterprise organizations (the API key needs the `read:analytics` scope). Every entry has the form `dimension:value`. Entries repeated within one dimension are combined with OR, and entries in different dimensions are combined with AND. A request may hold up to 100 entries, and an unsupported dimension returns 400.

```
GET /v1/organizations/analytics/connectors?date=2026-06-15&filter[]=product:chat&filter[]=product:cowork&filter[]=connector_name:github
```

This reads as: the connector is github, and the product is either chat or cowork.

The four dimensions each have their own value form.

- **`connector_name`** ignores case. A display name such as 'GitHub MCP' also matches the normalized stored form, 'github'. Some rows have an opaque connector id as their `connector_name`, and those rows also match on the connector's display name, held in `connector_display_name`.
- **`product`** is `chat`, `claude_code`, `cowork`, `office_agent` or `chat_cowork_unified`. The last value is accepted only where Chat and Cowork unified is available.
- **`rbac_group_id`** identifies an RBAC group by its tagged id (`rbac_group_...`, the form that responses and the spend-limits API emit) or by a bare group UUID. Attribution follows the time of usage: the filter matches users who held the group at any point during each covered UTC day.
- **`user_id`** takes a member's tagged id (`user_...`), as responses emit it.